# Worked example: a week of Claude Tag activity

An administrator on a Claude Enterprise plan wants to know how often members used Claude Tag in Slack during one week. The Claude API's List User Activity endpoint answers this with a key that has the `read:analytics` scope. `ending_date` is exclusive, so this request covers seven UTC days:

```bash
curl "https://api.anthropic.com/v1/organizations/analytics/users?starting_date=2026-09-07&ending_date=2026-09-14" \
    -H 'anthropic-version: 2026-10-21' \
    -H "Authorization: Bearer $ANTHROPIC_API_KEY"
```

The figures come from `claude_tag_metrics`, which describes a user who has linked a Claude account. Deployments that do not offer Claude Tag reporting omit the object.

Each day contributes 1 to `active_day_count` if the user was active in Claude Tag and 0 otherwise, and a date range adds the days together. Suppose Ana was active on three days and Ben on five. Their rows show 3 and 5. If they are the only active members of one RBAC group all week, adding `group_by[]=rbac_group_id` gives that group 8, the total of each member's active days, which is more than the seven days requested.

Next, the administrator compares the rows with the Claude Tag counts from `/summaries` and finds a gap. Slack users who have not linked an account appear only in the `/summaries` counts, so per-user rows do not add up to them.

Two other results need interpretation. With a `project_id` filter, `active_day_count` is 0, unless Claude Tag data cannot be read for the request, in which case it is null. On an unfiltered row, null means either that the data could not be read or that no covered day was measured.